Nearly everything in Yuki's pipeline comes out marked critical. She built two stages for auditing her company's embedded web server, and the second stage simply copies the rating that the first one assigned.

The Claude Cookbook's vulnerability detection agent (Claude Agent SDK, Python, `claude-opus-4-7`) avoids that hand-off on purpose. Its find agent searches for memory-safety bugs, and its triage step, a fresh `query()` call, filters the results. Triage deliberately does not inherit the find agent's severity scores. Its prompt instead says to "derive severity from reachability across the trust boundaries in the threat model", where the threat model is the document of entry points and threats written earlier in the pipeline.

Re-deriving severity independently is a cheap way to catch overconfidence. Yuki can stop copying the first stage's ratings, give the second stage the threat model and read access to the code, and have it score each finding itself.